A team whose backend needs to forward user messages to Claude on Google Cloud's Vertex AI is not tied to one vendor's library. The server can use an SDK published by Anthropic, or it can use one of the official Vertex SDKs published by Google. It can also skip an SDK and send a plain HTTP request to Vertex AI. This call is the Request to Vertex step, the second of five steps in the request lifecycle.